`x-should-retry` is a response header, valued `true` or `false`, that tells a Claude API SDK whether to try a failed request again. When the header is present, the SDK does what it says. Without it, the SDK applies its own rule and retries connection errors, timeouts, and the HTTP statuses 408, 409, 429, and 500 and above. The Go SDK is a partial exception, because it retries some create methods in fewer cases.